**Glossary: terms that surround the Claude bash tool**

**Bash tool.** An Anthropic-provided tool, currently `bash_20250124`, through which Claude requests shell commands. It is a client tool: the developer's application executes each command and returns the output in a `tool_result` block.

**Code execution tool.** A different tool, whose work happens in a sandboxed container belonging to Anthropic. An application that supplies it together with the bash tool gives Claude two execution environments, the local bash session and that container, with no state shared between them. A file written in one is absent from the other, so prompt Claude to tell the two apart.

**Endpoint.** Bash tool requests go to the Messages API, `/v1/messages`, with the `bash` tool included. All models support it.

**HIPAA readiness.** The bash tool is eligible.

**Platforms.** The tool is available on the Claude API, Amazon Bedrock, Amazon Bedrock (bedrock-runtime), Claude Platform on AWS, Claude Models on Google Cloud (Anthropic managed), Claude Models on Google Cloud (Google managed) and Microsoft Foundry.

**Text editor tool.** A tool for viewing and modifying text files in order to debug, fix and improve code. It complements bash: Claude changes a file with the editor, then asks through bash for the command that runs it.

**Zero data retention (ZDR).** The bash tool is eligible, as a client-side tool that runs in the developer's environment. The eligibility carries one exception: restrictions apply to Covered Models.